Marcus has to roll Claude out to several hundred sales and finance staff who have never used AWS command-line tools. His draft plan includes a task to create a client ID and send it to every laptop, and he can delete that task.

In-app AWS sign-in in Claude Desktop on 3P with Amazon Bedrock fits this group: users sign in inside the app, with no AWS CLI and no per-device preparation. The sign-in runs against the organization's own AWS IAM Identity Center instance. At runtime the app registers an OIDC (OpenID Connect) client dynamically with that instance, so nobody creates or distributes a client ID. Marcus only distributes the four `inferenceBedrockSso*` keys in the managed configuration. In the in-app configuration window, the matching fields are AWS SSO start URL, AWS SSO region, AWS SSO account ID and AWS SSO role name.